Grace maintains an internal web page that shows why token exchanges fail, and her draft pastes the failure message straight into the page's markup.

That message is `status.detail` on a `platform_federated_authentication` activity from the Claude Compliance API (`GET /v1/compliance/activities`). It is a human-readable explanation supplied when the exchange did not succeed, which makes it useful for troubleshooting. However, it may contain error text and values copied verbatim from the header of the presented token, such as `kid` and `alg`. Whoever sent the token can thus influence the string, so it must be treated as caller-supplied free text.

For Grace, that means escaping it before display, as she would any outside input. In Python:

```python
import html

status = activity.get("status") or {}
safe_detail = html.escape(status.get("detail") or "")
```